**`agent.` event types in Managed Agents sessions**

The `agent.` prefix marks ten session event types in Managed Agents, which is in beta on the Claude API:

- `agent.message`
- `agent.thinking`
- `agent.tool_use`
- `agent.tool_result`
- `agent.mcp_tool_use`
- `agent.mcp_tool_result`
- `agent.custom_tool_use`
- `agent.thread_message_received`
- `agent.thread_message_sent`
- `agent.thread_context_compacted`

These strings match the `type` field on returned events, so any of them can be passed to the `types[]` filter of List Events (`GET /v1/sessions/{session_id}/events`).